**Q: I added `browser_toolset_20260801` to my Claude API request and want Claude to attach a file to a web form. Is that supported out of the box?**

The browser use tool has a `file_upload` member, but it is disabled by default. Turn it on through `configs`:

```json
{
  "type": "browser_toolset_20260801",
  "configs": {
    "file_upload": { "enabled": true }
  }
}
```

The member sets the files on a file-input element, identified by `target` (a `RefTarget`, meaning a referenced element). Files come from `paths` on the filesystem of your executor, the code that runs the calls, or from `document_ids` that your application has staged. A call may supply both but needs at least one. Leave the member disabled unless the task needs it.